**Analytics access through a Claude Enterprise custom role**

Analytics access is one of the admin permissions a Claude Enterprise custom role can give a member. A member who holds it views analytics in Settings > Analytics. The analytics are not viewed in organization settings, so an admin verifying the permission after setting up role-based permissions should check Settings > Analytics for that member.